Setting the retention mode to `none` in an AWS account with zero data retention (ZDR) causes Amazon Bedrock to block any model that would store requests or responses. Check your models before making the change. Two situations route you to your Anthropic account team. If the account or project serves Claude Fable, leave the mode untouched and contact them, because `none` can block Claude Fable. If the account or a project was set up for Enterprise Frontier Safeguards, ask them before changing its mode.